**Q: I own our brand system and the guidelines change often. Is just pointing Claude Cowork at the folder enough, or should I set up something more?**

As the maintainer, take one more step and create a project from that folder. The basic setup for a brand skill in Claude Cowork is a single folder on your machine holding the brand files, such as the guidelines PDF, the voice and tone doc and the tokens JSON, with access granted in the Claude desktop app. Claude reads from it and writes the skill definition back. For the person who maintains the brand system, creating a project from that brand folder is recommended so that updates to the guidelines flow through.